**Q: My logs show "Claude-Agent" in the User-Agent, so that proves the visit came from Anthropic, doesn't it?**

It doesn't. Anyone can send a User-Agent header that contains `Claude-Agent`, so the token alone is only a claim. Anthropic-hosted browsers, which some Claude products such as Claude Duet use to complete tasks at a user's direction, do add that token, but real traffic of this kind also originates from a published set of IP addresses. Before you conclude that a request is genuine, take its source IP and check it against the addresses listed under Claude-Agent at https://claude.com/.well-known/sail. Compare against a current copy of that file, since the addresses may change over time.